**New to this. A customer created their Claude organization today and linked to our app, but they haven't bought anything. I expected an out-of-credit 402 and got a 403. What's going on?**

Claude Platform linked billing (beta) lets a new organization link to your OAuth app before its billing is set up. Until it is, requests billed to it on the Claude API return `403 user_profile_not_billable`. The `402 linked_organization_spend_limit_reached` code goes to an organization that has billing set up but no credit.

Ask the customer to buy credits on their Billing page (https://platform.claude.com/spending/billing), then resend the request. A purchase can take some time to apply, so if either error still appears, try again later.